**Q: I came across something called Reco in the Claude marketplace. What is it, and what does it actually hook Claude up to?**

Reco is a connector listed in the Claude marketplace under the tagline "SaaS & AI security context for AI-native investigations". It works through Reco's MCP (Model Context Protocol) server, which connects Claude directly to a customer's Reco tenant, meaning that customer's own Reco environment. Once the connection is in place, Claude can be asked about live security data held in that tenant, such as threat alerts and identities. The marketplace listing has an "Add to Claude" link and names 24 tools, among them `list_threat_alerts`, `list_identities` and `list_ai_agents`.